`org:admin` is the scope that lets a token manage a whole Claude Console organization. A token carrying it is short-lived, and it acts as either a person or a service account. Organization management is separate from model access: when `org:admin` is the token's only scope, the token can't call Claude, so it won't send a message.